**Two project usage URLs exist in the Claude Enterprise Analytics API. Is one just an alias of the other?**

They report different things, and no project ID appears on both.

```
/v1/organizations/analytics/projects
/v1/organizations/analytics/apps/chat/projects
```

The first covers the new projects experience, in which a project is one ongoing conversation where Claude coordinates related work and starts a thread for each task. The second covers classic projects only, which bundle chats.

To see all of your organization's project usage, call both. Usage in the new experience isn't counted in the classic figures, so those figures can drop as users adopt it. A report built on the classic endpoint alone could show a decline that reflects people changing experiences.